`gateway.config` in `values.yaml` is where a Helm install of the Claude Enterprise MCP tunnel stack holds the `mcp-proxy` fields, such as `routes` and `log_level`. The related values `gateway.extraVolumes` and `gateway.extraVolumeMounts` mount a certificate authority (CA) bundle in the proxy's container. `config/mcp-proxy.yaml` is the Docker Compose counterpart for the fields, and a Compose install supplies the bundle as a read-only bind mount on the `mcp-proxy` service.